# Tutorial: two MCP servers in one Python request

A scheduling helper needs every tool from one remote server and a restricted set from a calendar server. The MCP connector, in beta on the Claude Messages API, can reach several Model Context Protocol servers in a single request. Each server is described once in `mcp_servers` and configured by an `mcp_toolset` entry in `tools`.

```python
import anthropic

client = anthropic.Anthropic()

response = client.beta.messages.create(
    model="claude-opus-5-6",
    max_tokens=1000,
    messages=[{"role": "user", "content": "What is on my calendar on Friday?"}],
    mcp_servers=[
        {
            "type": "url",
            "url": "https://example-server.modelcontextprotocol.io/sse",
            "name": "example-mcp",
        },
        {
            "type": "url",
            "url": "https://calendar.example.com/sse",
            "name": "google-calendar-mcp",
            "authorization_token": "YOUR_TOKEN",
        },
    ],
    tools=[
        {"type": "mcp_toolset", "mcp_server_name": "example-mcp"},
        {
            "type": "mcp_toolset",
            "mcp_server_name": "google-calendar-mcp",
            "configs": {
                "delete_all_events": {"enabled": False},
                "share_calendar_publicly": {"enabled": False},
            },
        },
    ],
    betas=["mcp-client-2025-11-20"],
)
```

The first toolset carries only the two required fields, `type` and `mcp_server_name`. That is enough to enable all of the server's tools with default configuration; `default_config`, `configs`, `cache_control` and `tools` can all be left out.

The second toolset is a denylist. Every calendar tool stays on except the two switched off in `configs`. Disabling write or destructive tools in this way is recommended for read-only assistants, and for applications in which a person should confirm before state changes.

Count the entries before sending. The API requires exactly one toolset for each server in `mcp_servers`, so two servers need two toolsets, and a toolset cannot name a server that is not defined.